**Where transcript entries go first when a store is attached**

Attaching external storage to a Claude Agent SDK query doesn't bypass the local filesystem. Transcript entries land on local disk first, written by the Claude Code subprocess that the SDK spawns. Afterward, the SDK passes them to `append()` on your `SessionStore` adapter, which saves them in your object store, key-value store, or database. This order of disk first and store second applies in both the TypeScript and Python SDKs and is called the dual-write architecture.